**`content_scan.status` and the verdicts it allows (Plugins API)**

`content_scan.status` in the Claude Enterprise Plugins API tells where a plugin scan stands: `processing` while it runs, `completed` once it is done, or `errored` when no result can be reported. Only `completed` comes with a value in `content_scan.assessment`, which is `null` otherwise. That value is `pass` when nothing was found, `fail` when something was found that blocks use, and `unknown` when there is no verdict. `warn` has two meanings: something found that does not block use, or a failed scan that was allowed in claude.ai.